An architecture studio's IT developer has built a small chat bot that posts notable events from the company's Claude account. A partner asks for one more alert: a message whenever somebody adds, reworks, or removes a recurring Claude job. After a day of test changes, the bot has posted nothing.

The bot reads the Compliance API's Activity Feed, and the silence is expected. The feed does not record a user creating, editing, or deleting a scheduled task. Polling for tasks is no substitute, because no Compliance API endpoint lists or retrieves them.

The developer should tell the partner that this alert cannot be driven by the feed. In a Claude Enterprise organization, the remote session list does return cloud runs of Cowork scheduled tasks, though not most runs of Claude Code cloud scheduled tasks, so many of the conversations themselves can still be retrieved.